The environment worker, the Anthropic SDK component (Python, TypeScript, and Go) that runs tools in a Managed Agents self-hosted sandbox, can deliver OpenTelemetry spans once two steps are done. First, set up SDK tracing in the process that runs the worker: install the SDK, register a tracer provider, point an exporter at your platform, and configure the options. Second, let the sandbox send network traffic to your observability platform or OpenTelemetry Collector. For a request that sends a tool result, the API span nests under the worker's SDK span.